# Design note: how AI Fluency for Scientists is sequenced

The Claude Academy course AI Fluency for Scientists (beta) moves from preparation, through delegation, to measurement. Its six sections run in this order:

1. Lay the groundwork
2. Give AI the context and goals it needs
3. Build good habits for working with AI
4. Learn to work agentically
5. Find the edge of Claude's evolving capabilities
6. Set benchmarks for the progress that matters to you

Planning comes first. The course advises settling two things before an AI receives any of your work: how the two of you will collaborate, and what data you are comfortable sharing with it.

Context follows. An AI that knows nothing about a project tends to produce generic answers, so the second section covers what an AI needs to know in order to be helpful and how to carry that knowledge of your research, methods and goals from one session to the next.

The format is practical. A lesson lasts from 2 to 7 minutes, and the majority are exercises done directly in Claude.

Three things that learners build line up with the themes of this sequence. A workspace in which Claude already knows the learner's research, so that it needs no further explaining, matches the second section's theme of context. An agent that finds new papers in the field and reports every week is an outcome of the fourth. A five-task benchmark, which shows whether a new model is better at the learner's work, corresponds to the sixth.